# Worked Example: Adding a Jurisdiction the Tracker Has Not Seen

Suppose a company is setting up the entity-compliance skill from Anthropic's claude-for-legal corporate-legal plugin, and one entity is registered somewhere the skill's built-in reference table does not cover. The tracker file, `compliance-tracker.yaml`, has three top-level blocks, `metadata`, `custom_jurisdictions` and `entities`, and the middle one is still empty:

```yaml
custom_jurisdictions:
  []
```

The skill has Claude state that it lacks filing requirements for the jurisdiction and then ask four questions about the entity there:

1. What type of filing is required: annual report, franchise tax, confirmation statement, annual return or something else?
2. When is it due: a fixed date like May 1, an anniversary month, or other?
3. What is the typical fee? An approximate figure or "unknown" is acceptable.
4. Who is the registered agent or local filing agent there?

The answers are stored in this form:

```yaml
custom_jurisdictions:
  - jurisdiction: "[State / Country]"
    jurisdiction_type: "[US state / Canada province / EU member state / other]"
    filings:
      - type: "[filing type]"
        due_basis: "[fixed: MM-DD / anniversary month / other description]"
        typical_fee: "[amount or unknown]"
        notes: "[any other relevant information — e.g., local agent required, filing in local language]"
    added_by: "manual"
    added_date: "[date]"
```

If the company has a second entity in the same place, that entity is covered too, since a custom definition applies to all entities in the jurisdiction. Later `--init` runs and newly added entities pick it up automatically.

When the jurisdiction is international, this flow is always required, because international filings vary enormously from one jurisdiction to another. Filing type, cadence and fee are then confirmed with the local filing agent or registered office agent before anything is written to the tracker.